**Q: I handle data management and want to know which dictionary Anthropic's clinical-trial-protocol skill writes into the protocol for coding adverse events, and at what levels.**

It specifies MedDRA, the Medical Dictionary for Regulatory Activities, for all adverse events. The clinical-trial-protocol skill, part of the anthropics/healthcare repository, leaves the version as a placeholder to be filled in for each protocol and offers 25.1 only as an example, so the protocol has to state which version the study uses.

Three levels of coding are named. Each event is assigned a Lowest Level Term (LLT) and a Preferred Term (PT), and it also receives a System Organ Class (SOC) for analysis. This coding text belongs to subsection 8.3.5, Adverse Event Reporting, of the preliminary protocol that the skill generates.